# How Claude Code recovers from a failed fullscreen start

The Claude Code CLI has two renderers. The classic renderer writes into the terminal's ordinary scrollback, and fullscreen rendering, a research preview, uses the alternate screen buffer. When a fullscreen session crashes early, Claude Code falls back to the classic renderer for the next session on that machine.

"Early" has an exact meaning. A session has started successfully when two things are true: it has drawn its first frame, and afterwards it has either run for 10 seconds or been closed by you with `/exit`, Ctrl+C, or Ctrl+D. A crash before that point is a failed start.

The fallback has two stages, and the line printed at startup shows which one applies.

The first failure produces this line:

```
Claude Code's fullscreen renderer didn't finish starting last time on this machine
```

That session uses the classic renderer, but the fallback is temporary. The session you start after it attempts fullscreen rendering again.

A second failure produces a different line:

```
Claude Code's fullscreen renderer has repeatedly failed to start on this machine
```

From then on the classic renderer stays in place, and only updating Claude Code or running `/tui fullscreen` ends that state. The later classic sessions print no message, so the line above is the only startup notice you get.

Versions before v2.1.236 had no such fallback: they went on launching sessions in fullscreen rendering after a failed start.